Planners using a festival scheduling app tap the "exhaustive check" checkbox while they are still typing. The developer sends a request on every tap, filling the history with notices that contradict each other.

In Anthropic's orchestration mode example (Claude API, Python SDK, `claude-opus-5-6`), toggling touches only local state:

```python
def set_mode(self, mode_on: bool) -> None:
    if mode_on == self.mode_on:
        return
    if not mode_on:
        if self._mode_announced:
            self._exit_pending = True
    else:
        self._exit_pending = False
    self.mode_on = mode_on
```

`ModeAgent.set_mode()` calls no API. Any notice travels with the next user turn as a mid-conversation system message, a feature of supported models and platforms. Unticking the box before the mode was ever announced queues no exit notice (`MODE_EXIT`), since `_mode_announced` is still `False`. Unticking and reticking an announced mode between two turns clears `_exit_pending`, so the model never hears about the brief off state.